**Does zero data retention cover Agent Skills?**

*I had it in my head that zero data retention applies to every Claude API feature. Is that true for requests that use Skills?*

It is not true for this feature. Agent Skills through the API, the folders of instructions, scripts, and resources that you attach with the Messages API `container` parameter, are not eligible for zero data retention (ZDR). Skill data is kept under the standard retention policy instead. The feature's stable status is a separate matter: Agent Skills are stable on the Claude API, yet they remain outside ZDR eligibility.